Dependency debt appears among the six technical debt categories in the tech-debt skill of Anthropic's Engineering plugin, which is published in the GitHub repository anthropics/knowledge-work-plugins. The skill illustrates the category with outdated libraries and unmaintained dependencies. The risk it assigns is security vulnerabilities, written in the skill's table as "Security vulns".